Marcus, a QA tester, keeps a tally of bugs he reproduces on a sticky note while he works in Claude Code. He would rather tap one key in a panel and have the number go up.

A `Button` element in a Claude Code mod gives him that. He gets it from `$.ui.resolve(e)` inside the mod's `ui.render` hook. Its props include `key`, `label`, `hotkey`, `plain`, `dimColor`, and `onPress`, a callback that runs when the button is pressed:

```javascript
const { Button } = $.ui.resolve(e)
const addOne = Button({
  key: 'more',
  label: 'Add one',
  hotkey: 'a',
  onPress: async () => {
    count += 1
    $.ui.invalidate('ui.render')
  },
})
```

Marcus places `addOne` among the `children` of the tree his hook returns. Pressing `a`, the hotkey, runs `onPress`, which raises his module-level `count` and asks Claude Code to draw again so a `Text` showing the count updates.